**MCP connector: its job when the server sits behind a tunnel**

The MCP connector is what lets a Messages API request use servers exposed through MCP tunnels on Claude Platform, the research preview for reaching private Model Context Protocol (MCP) servers. A tunneled server goes into the `mcp_servers` array like any other remote MCP server. The request body and `anthropic-beta` header keep the connector's standard format, and only `url` is specific to the tunnel. An entry in Python:

```python
mcp_servers=[
    {
        "type": "url",
        "url": "https://docs.YOUR_TUNNEL_DOMAIN_HERE/mcp",
        "name": "docs",
    }
]
```

The request must be made in the workspace where the tunnel was created.